A freelance developer's bot for a real estate agent saves notes correctly, but the agent never gets a written confirmation. The code runs the function and stops there.

Claude needs the outcome sent back as a `tool_result` block. The Claude Cookbook's Pydantic tool use recipe (April 12, 2024) makes a second Claude API call with the Python SDK, where `MODEL_NAME` is `"claude-opus-5-5"`:

```python
response = client.messages.create(
    model=MODEL_NAME,
    max_tokens=4096,
    messages=[
        {"role": "user", "content": user_message},
        {"role": "assistant", "content": message.content},
        {"role": "user", "content": [{
            "type": "tool_result",
            "tool_use_id": tool_use.id,
            "content": str(save_note_response),
        }]},
    ],
    tools=tools,
)
```

`message` is Claude's first reply and `tool_use` is the tool call block inside it. The three messages are the original request, that reply's content, and a `user` message carrying the result. `save_note_response` is a Pydantic result object converted with `str()`, and the `tools` list of tool definitions is passed again.